**REVIEW.md (anthropic-sdk-csharp): new runtime checks**

`REVIEW.md` in anthropics/anthropic-sdk-csharp flags as Important a new runtime check of an API response, including a model's tool input, or a new runtime type check of input the caller's types cover, where the code could go on without it. Four cases are exempt: a null check on an optional value, a value that decides a security or permission question, a tool runner parsing a model's tool input into the tool's declared type, and reading into an error body that may not be an object where the read would otherwise throw. The fields read from that body still pass through as-is.